**IntelliSense offered it, so it's safe to build on?**

*While writing a wrapper around the Anthropic C# SDK, autocomplete showed me a helper I can't find documented anywhere. It compiles fine. I've always assumed anything I can call is part of the supported contract.*

That assumption doesn't hold for this package. Being callable from your code says nothing about stability. The C# SDK contains library internals that are technically public yet not intended or documented for external use, and those can change in a backward-incompatible way in a minor release. This is one of two stated exceptions to the SemVer conventions that the `Anthropic` package otherwise generally follows. Check the C# API Reference, which lists every API method and parameter, and build your wrapper on documented members where you can.